# Interview practice: what survives a `Delete*` deny?

*Prompt: a role on Claude Platform on AWS has broad permissions and one guardrail, a `Deny` on `aws-external-anthropic:Delete*`. Explain which of these four operations it can still perform.*

**Deleting a user profile.** A strong candidate starts with the one that is blocked. `DELETE /v1/user_profiles/{id}` maps to `DeleteUserProfile`, which the pattern matches. The sibling routes stay open: `POST /v1/user_profiles` (`CreateUserProfile`), `GET /v1/user_profiles` (`ListUserProfiles`), `GET` and `POST /v1/user_profiles/{id}` (`GetUserProfile`, `UpdateUserProfile`), and `POST /v1/user_profiles/{id}/enrollment_url` (`CreateUserProfileEnrollmentUrl`).

**Archiving a workspace.** The guardrail does not stop it, because the action is `ArchiveWorkspace`. To shut off all writes under `/v1/organizations/workspaces`, the deny has to name `CreateWorkspace`, `UpdateWorkspace`, and `ArchiveWorkspace`.

**Removing a customer-managed encryption key (CMEK) registration.** The HTTP method is `DELETE`, but the action is `DisableKey`. Neither `DisableKey` nor `RegisterKey` is matched by `Create*`, `Update*`, or `Delete*`. A good answer separates two checks here. IAM lets the call through, and the platform then rejects it if any workspace still uses the key. Blocking all writes under `/v1/organizations/external_keys` means denying `RegisterKey`, `UpdateKey`, and `DisableKey`.

**Closing a Safety Case.** Safety Cases concern messages flagged by automated safety monitoring. A case closes when someone responds through `POST /v1/compliance/review/cases/{id}/respond`, which `RespondToAccountComplianceReviewCase` authorizes. The name does not start with `Delete`, so a role granted that action can still close cases.

*Scoring: full credit goes to an answer that blocks only the first operation and names the action behind each of the other three.*